Viktor is working through the shutdown checklist for his company's Claude Enterprise organization. Everyone has moved to the desktop setup on the company's cloud provider. He'd like to keep the record of recent activity for troubleshooting, and he assumed it had traveled with the users' history.

Audit logs don't move to Claude Desktop on 3P (Claude Desktop on a third-party provider), and the user import doesn't bring them over. An Owner or Primary Owner can export the past 180 days of audit logs before closing the organization.

One exception applies: an organization that uses customer-managed encryption keys uses the Compliance API instead. Viktor checks which case fits his company. It doesn't use customer-managed encryption keys and he is an Owner, so he runs the audit log export himself and puts that step ahead of closing the organization.